**Got my PNG as a base64 string. What's the exact shape of the block for the Claude API?**

It goes into a user message's `content` list as an image content block. The outer `type` is `"image"`, and a nested `source` object says how the picture is delivered. For a PNG file, the Claude Cookbook's "Using vision with tools" recipe uses this structure in Python:

```python
{
    "type": "image",
    "source": {
        "type": "base64",
        "media_type": "image/png",
        "data": base64_string,
    },
}
```

Note the two separate `type` keys: the outer one marks the block as an image, and the one inside `source` marks the encoding as base64. `media_type` is `"image/png"` for the PNG, and `data` holds the encoded string itself, shown here as the variable `base64_string`.